**Looking for a lower bill from server-held history?**

Having the Claude Messages API keep a conversation on the server shrinks each request, but it does not alter what the API charges or how its rate limits apply. Nothing gets cached as a side effect, either. A developer who wants prompt caching still decides where the cache breakpoints go, and should expect a few caching limits to differ from the non-thread case. This holds for message threads (beta), which are turned on through the `thread` request field.